A team that keeps repeating one document review can convert it into an Agent from inside Claude. The connector that offers this is Kolena, and the result is called a Kolena Agent. Its Claude marketplace page, claude.com/marketplace/plugins/kolena-connector, sums up the idea in three steps: "Codify document workflows. Run them on everything. Act on what they find".